Whether a target can assign a contract, and on what conditions, is one of the questions in the default buy-side M&A review in Anthropic's claude-for-legal tabular-review skill. An agreement may be silent on the point, need consent, need consent not unreasonably withheld, be freely assignable, be assignable to affiliates, or be non-assignable. Those answers map to a fixed list:

```yaml
      options: [silent, consent_required, consent_not_unreasonably_withheld, freely_assignable, assignable_to_affiliates, non_assignable]
```

In the "M&A Diligence — Standard" schema the result goes in the column with the id `assignment`.